To get optimal performance from a browser video app built on Zoom's Video SDK, the server should send `Cross-Origin-Opener-Policy: same-origin` together with `Cross-Origin-Embedder-Policy: require-corp`. This advice comes from the partner-built Zoom plugin for Claude (anthropics/knowledge-work-plugins), whose Video SDK for Web reference gives it under the SharedArrayBuffer heading. From v1.11.2 of the SDK, according to that reference, SharedArrayBuffer is not strictly required; the word it uses is "elective".